**What carries over into the second call, and what is left off?**

Once a Claude Opus 5.6 conversation has paused for threshold compaction, the beta automatic summarization of the Messages API, another call produces the reply that gets stored. In Anthropic's Python example, that call drops the pause flag, `pause_after_compaction`, but does not turn compaction settings off. It continues to pass `betas=["compact-2026-01-12"]` together with `context_management={"edits": [{"type": "compact_20260112"}]}`. The history then receives this second call's `response.content` as the closing assistant message of the turn.